Tomás supports a university research group. A professor asks him whether the way Claude joins Slack conversations was set for the whole workspace, and Tomás checks his Terraform state for the answer.

The setting in question is the reply mode, which describes how Claude takes part in a channel. In the `anthropic_beta_claude_tag_slack_workspace` data source of the public-beta Anthropic Terraform provider, `sources.reply_mode` names the settings level it comes from: the channel, when the channel stores one. With `include_inherited=true` and no stored mode, it is `default`.

Only a channel stores a reply mode, and no settings level passes one on, so `settings.reply_mode` is always null on a workspace. Tomás can tell the professor that no workspace-wide mode exists.

```hcl
data "anthropic_beta_claude_tag_slack_workspace" "lab" {
  id                = var.workspace_id
  include_inherited = true
}

output "reply_mode_source" {
  value = data.anthropic_beta_claude_tag_slack_workspace.lab.sources.reply_mode
}
```